**Should the winning settings from a Claude API latency search land as one big commit?**

No. Throughout a measured latency search on an eval, the settings under test sit in the test runner or behind a flag. Once the user has chosen a result, its changes arrive as uncommitted edits, one change at a time, or as one patch file per change when the user is away. Nothing is committed until the user gives the word. Committing the report and the timing code is offered, with "don't commit" among the options. There is one step after cutover: look at the production timing logs at the percentile that the search was optimizing.